A logistics coordinator at a regional distributor wants a small internal tool for tracking damaged shipments. The engineering team has a long backlog, and she has been told that her request will wait months. She wonders whether her own team could make the tool and keep it running.

Base44 is meant for this case. It is an app-building platform powered by Claude and listed in the Claude Marketplace. The listing describes it this way: "Teams in organizations can build, ship, and run their own internal apps, no developer required." The coordinator's team would therefore handle all three stages itself, building the app, shipping it and then running it. Her organization can get Base44 through the Claude Marketplace, and the listing invites buyers to contact the team to find the right path.